The legacy `openURL` command path appears in the Zoom plugin's Virtual Agent troubleshooting guide under "Deprecated URL Command Usage". The guide, part of the Zoom plugin for Claude, reports as the symptom that this path behaves unpredictably across versions. As the fix, it recommends DOM links with `target="_blank"` or calls to `window.open`, together with explicit native navigation handlers.